**Going above "high" reasoning for a single Claude request**

*Apple's Foundation Models framework only seems to name reasoning levels up to high. I've got one tough prompt in my app and would love more effort on just that call. Am I capped?*

No. The framework's named levels do end at high, but Claude for Foundation Models, the beta Swift package, accepts a custom reasoning level that names a Claude effort. Pass `.custom("xhigh")` or `.custom("max")` for that request, and it maps directly to the Claude effort level with that name. Two conditions apply. Your model has to accept the level you name. Also, the `fixedEffort:` argument of `ClaudeLanguageModel`, which pins effort for all requests, overrides per-request hints, so leave it unset when you want to raise effort on one call.